**Same key for claude.ai chats and agent sessions?**

*Already pulling claude.ai chats with a Compliance Access Key. Need a new scope for Claude Code or Cowork sessions?*

No new scope is needed. In the Compliance API, `read:compliance_user_data`, the scope that retrieves claude.ai chats, files, and projects, also covers sessions. A Compliance Access Key that carries it can list the sessions your users run in Claude apps and agents, such as Cowork and Claude Code, and can retrieve the transcripts of those sessions.

A Console Admin API key is no substitute here, since it works only with the Activity Feed and Safety Cases. Expect a gap for any period when the Compliance API was off: for Claude Enterprise organizations, local session transcript content isn't captured during that time and can't be recovered.